An OAuth app for signing in with Claude (beta), the registration that lets a product accept Claude accounts for login, is in testing from the moment it is newly registered. While in testing, it accepts sign-ins from its test users and from nobody else. Opening it to other people takes action from two parties: the developer publishes the app, and Anthropic reviews it.